An associate at a buyout fund has four conversations booked in one week: a presentation by a target company's management, a call with an industry expert, a reference call with a customer, and a session with an advisor. She needs to know what to ask in each.

The `dd-meeting-prep` skill covers this work. It belongs to the private-equity vertical plugin in Anthropic's GitHub repository anthropics/financial-services, and it prepares users for due diligence meetings, the conversations an investor holds while examining a business. For each meeting it generates three things: a targeted question list, benchmarks to reference, and red flags to probe. The questions are structured by meeting type, so each meeting is prepared on its own terms.

The repository states that its outputs are draft work product for review by a qualified professional and are not investment advice.